Priya sells logistics software and has a first call tomorrow with a company she knows almost nothing about. She already has Claude open for drafting her notes and would rather not switch between a dozen browser tabs to learn who she is talking to.

The tool that fits is Sumble, a plugin listed in the Claude marketplace on claude.com. Its tagline there reads "Deep research any account's teams, tech, and people". In sales language, an account is a company you are selling to or want to sell to. The listing says Sumble lets users research any company directly from Claude, so the research happens in the same conversation where Priya is writing. To set it up, she opens the Sumble page at claude.com/marketplace/plugins/sumble and chooses "Add to Claude".